`status` is a read-only String attribute of the `anthropic_beta_deployment` data source in the Anthropic Terraform provider (public beta). It holds the computed status of a Claude Managed Agents deployment, either `active` or `paused`. There is no archived value: an archived deployment reports `active` with `archived_at` set. `archived_at` gives the time the deployment was archived and is null if it has not been.

```hcl
output "deployment_status" {
  value = data.anthropic_beta_deployment.example.status
}
```